**Recommended HD container sizes for Zoom Web SDKs**

The HD Video Resolution guide in the partner-built Zoom plugin (Anthropic's knowledge-work-plugins repository) recommends three container sizes for HD video in Zoom Web SDKs. It suggests 1280 × 720 for 720p in speaker view, at least 720 × 411 for 720p in gallery view, and 1920 × 1080 for 1080p. The 1080p size is marked as speaker view only.

```javascript
// For 720p in speaker view
const speakerContainer = {
  width: 1280,
  height: 720
};

// For 720p in gallery view (minimum)
const galleryContainer = {
  width: 720,
  height: 411
};

// For 1080p (speaker view only)
const fullHDContainer = {
  width: 1920,
  height: 1080
};
```